**We write PHP on the web side and Go for workers. Both need to create agents and start sessions with Claude Managed Agents on Amazon Bedrock. Cheat sheet, please?**

For the beta of Claude Managed Agents on Amazon Bedrock, PHP uses `$client->beta->agents` and `$client->beta->sessions`, while Go adds a Bedrock level: `client.Beta.Bedrock.Agents` and `client.Beta.Bedrock.Sessions`. The full set, in case another language joins later:

| SDK | Agents | Sessions |
| --- | --- | --- |
| Default form (Python, TypeScript) | `client.beta.agents` | `client.beta.sessions` |
| C# | `client.Beta.Agents` | `client.Beta.Sessions` |
| Go | `client.Beta.Bedrock.Agents` | `client.Beta.Bedrock.Sessions` |
| Java | `client.beta().bedrock().agents()` | `client.beta().bedrock().sessions()` |
| PHP | `$client->beta->agents` | `$client->beta->sessions` |

If one of the other Claude Managed Agents guides shows a different name, keep the names above on Amazon Bedrock.